# Code review: moving a Claude Messages curl call to Amazon Bedrock

The pull request changes a script that calls the Claude API at `https://api.anthropic.com/v1/messages`. The author replaced only the URL:

```bash
curl https://bedrock-mantle.$AWS_REGION.api.aws/anthropic/v1/messages \
    -H 'Content-Type: application/json' \
    -H 'anthropic-version: 2026-10-21' \
    -H "Authorization: Bearer $ANTHROPIC_API_KEY" \
    --max-time 600 \
    -d '{"max_tokens": 1024, "messages": [{"content": "Hello, world", "role": "user"}], "model": "claude-opus-5-5", "stream": false}'
```

**Comment 1: the URL is correct.** Amazon Bedrock serves the Messages API at `https://bedrock-mantle.$AWS_REGION.api.aws/anthropic/v1/messages`.

**Comment 2: replace the authentication.** The header `Authorization: Bearer $ANTHROPIC_API_KEY` belongs to the call to `api.anthropic.com`. On Bedrock the call authenticates with AWS SigV4 request signing instead of an Anthropic API key. Use `--aws-sigv4`, `--user` and the `x-amz-security-token` header.

**Comment 3: prefix the model ID.** The Claude API uses `claude-opus-5-5`, and Bedrock uses `anthropic.claude-opus-5-5`.

**Comment 4: leave the rest alone.** Both platforms' examples in the beta API reference send `Content-Type: application/json` and `anthropic-version: 2026-10-21`, and both set `--max-time 600`. Their bodies match apart from the model ID: `"max_tokens": 1024`, one `user` message saying "Hello, world", and `"stream": false`. The full examples also add `system`, `thinking` and `tools`, which are identical on both platforms.

The corrected call:

```bash
curl https://bedrock-mantle.$AWS_REGION.api.aws/anthropic/v1/messages \
    -H 'Content-Type: application/json' \
    -H 'anthropic-version: 2026-10-21' \
    --aws-sigv4 "aws:amz:$AWS_REGION:bedrock-mantle" \
    --user "$AWS_ACCESS_KEY_ID:$AWS_SECRET_ACCESS_KEY" \
    -H "x-amz-security-token: $AWS_SESSION_TOKEN" \
    --max-time 600 \
    -d '{"max_tokens": 1024, "messages": [{"content": "Hello, world", "role": "user"}], "model": "anthropic.claude-opus-5-5", "stream": false}'
```